**Q: I maintain an MCP client. With servers moving to explicit state IDs, do I need to add special storage or parsing for them?**

You need no handle-specific parsing. Under SEP-2567 (created 2026-03-11), a Model Context Protocol client sees a state handle, such as a `basket_id` returned by `create_basket`, as an ordinary string in a tool result. Your main responsibility is making sure that string survives context compaction, the step where a conversation is summarized and part of it is discarded. If the handle sits in the discarded portion, the state it names is orphaned. Clients that track tool-call results across compaction boundaries already handle this, so check whether yours does.